Retired teacher Walter is building a genealogy website as a hobby and has a firm rule: nothing beyond his monthly Claude Pro fee. One evening Claude Code tells him he has reached his limit and offers a way to continue with API credits.

Accepting would change how he pays. When a Pro, Max, or Ultra subscriber chooses API credits through Claude Code, usage is billed at standard API rates, which are distinct from plan pricing. If auto-reload is enabled in the Claude Console account, more credits are added automatically when the balance runs low.

To stay strictly within his plan's allocation, Walter declines the API credit option when it is presented and lets his usage period reset before using Claude Code again. He can monitor what remains with `/status`.